**Q: As far as I know, only the sandboxes of Claude Managed Agents can run on our own servers. Has that changed? We'd like to operate the entire thing ourselves.**

It has. Self-hosted Claude Managed Agents launched on November 12, 2026. With it, you run the whole Managed Agents service on your own infrastructure, not only self-hosted sandboxes. Agents, sessions, and session history are stored on your infrastructure as well. The server still sends model requests to a provider, which you choose and which is Anthropic by default. To request access, contact your Anthropic account team.